Samir maintains a Python MCP (Model Context Protocol) server whose `edit_document` tool changes documents. He has avoided testing edits by hand because he assumes each manual call would start from a blank slate, leaving no way to look at the result afterward.

That assumption doesn't hold for the MCP Inspector, the browser-based debugger included in the Python MCP SDK. The inspector maintains the server's state between tool calls, so an edit made by one call persists for the calls that follow. Samir can start it with `mcp dev mcp_server.py`, connect to his server, and run `edit_document`. When he next calls a tool that reads the same document, it sees the modified version. The carried-over state also means an earlier test edit is still present when he runs later tests.